**Claude platform Tunnels API: which calls make a new tunnel and show the ones I have?**

Both operations use the same path and differ only in HTTP method. A POST to `/v1/tunnels` is Create Tunnel, and a GET to `/v1/tunnels` is List Tunnels. Each of the two requests must carry the beta header `anthropic-beta: mcp-tunnels-2026-06-22`, because the Tunnels API is in research preview and may change without a deprecation period.

```
POST /v1/tunnels
anthropic-beta: mcp-tunnels-2026-06-22

GET /v1/tunnels
anthropic-beta: mcp-tunnels-2026-06-22
```